`billing_group_tag` is a key in the `admin:` block of a Claude apps gateway's `gateway.yaml` that turns on spend logging by group. Set it to a short label and redeploy. The label stays between Claude Code and the gateway.

```yaml
admin:
  billing_group_tag: team
```

If `gateway.yaml` had no `admin:` block before, the redeploy also turns on spend tracking, and developers begin to see their spend in `/usage`. Logging by group needs Claude Code v2.1.327 or later on gateway replicas and developers' machines.